**`local config` for MCP servers in Claude Code**

`local config` in the confirmation printed by `claude mcp add` means the Model Context Protocol (MCP) server is registered to you alone, in the current project alone. Start Claude Code in a different project and that server is not active there. Local is the default scope. To register a server one time and have it in all your projects, add it at user scope by passing `--scope user` to `claude mcp add`.